# Questions and answers for teams rolling out Claude Code 2.1.281

**Can the Claude apps gateway reach Amazon Bedrock in a different AWS account?**
Yes. Release 2.1.281 added `assume_role` for the gateway's Bedrock upstreams. The gateway assumes an IAM role through STS, in another AWS account if needed, and makes its Bedrock calls as that role. Using one session per developer is optional.

**Which Claude Desktop policy keys does the gateway now support?**
Its `desktop` policy blocks support newer Claude Desktop keys, including `blockReadsOutsideWorkingDirectories` and `disableBypassPermissionsMode`.

**How are fixed labels attached to telemetry?**
Through `telemetry.resource_attributes` in the gateway config. The labels go on the telemetry of Claude Desktop sessions and `/login` sessions.

**Will users notice a speed difference?**
Interactive startup improved because three tasks no longer run before the first frame: git reads, startup telemetry and the Bedrock/Vertex model-upgrade checks. Resuming a very long session that has been compacted is also quicker, and the gain is most noticeable through the Agent SDK and Claude Desktop.

**Is there a single switch for commit and PR attribution?**
Setting `"attribution": false` in `settings.json` hides all commit and PR attribution.

**Is that switch safe in a settings file the whole team shares?**
Not if some people run older CLI versions, because those versions skip a settings file that contains it. For files shared across versions, keep the object form.